Daniel, a freelance translator about to buy his first home in Singapore, likes to know what he's adding before he adds anything to Claude. He has found a property add-on and asks what is actually inside it.

ANJU Singapore Property Search lists two parts under "What's included". The first is called Anju, and its job is connecting to anjuspace.com, the ANJU site. The second is `anju-property-search`. That one searches ANJU for Singapore homes to buy or rent and helps the user decide between them. Its search spans HDB flats, condos, executive condos and landed houses.

For Daniel, this means one component provides the link to ANJU, while the other carries out the search and supports his choice among the homes it turns up.